Claude Opus 5.5 is unable to read thinking blocks written by Claude Fable 5.1, while Fable 5.1 can read a block from Opus 5.5. Consider one history sent through the Claude API to Fable 5.1, then Opus 5.5, then Fable 5.1 again. On the middle request, thinking 1 and 2 from Fable 5.1 go unread with no error, and Opus 5.5 writes thinking 3. On the final request, preserved thinking lets Fable 5.1 read all three blocks before it writes thinking 4.